A help desk technician at a design studio, Owen kept hearing the same complaint: when Claude Desktop failed to start several times in a row, it tried again at once, and staff could not tell him what had gone wrong. His workaround was to ask them to close everything and phone him.

Two changes in Claude Desktop v2.110.0 (2026-09-15) addressed this. The error screen shown after repeated crashes or failed starts was changed to say what happened and to offer a Restart Claude button. Crash recovery also began waiting progressively longer between retries instead of retrying immediately. On that version, Owen can ask a colleague to read him the explanation on the error screen and then press Restart Claude. A longer pause between recovery attempts is the intended behavior.